The beta tool runner in Anthropic's SDK uses a message thread by default, and that default matters for server-side fallback. Server-side fallback is the beta Claude Messages API feature that retries a refused request on another model, chosen through the `fallbacks` field. On a thread, the API might skip a fallback model. Code that goes through the beta tool runner can meet this behavior without ever having asked for a thread.